Once Claude Opus 4.8 has used up its other work while a build is still going, your tool loop should be ready for either of two moves. Claude may end its turn, perhaps to reply to the user. Or, having nothing further to do or say before a result shows up, it may call a tool that the application itself declared in `tools` and must answer. The build call remains open in both situations until a later message brings its outcome. In async tools on the Messages API (select models), that declared tool is the wait tool.